**When Claude leaves a merge for you to do**

A change to `.mcp.json`, to git's config files or to Claude Code's settings can hand a merge back to you: if Claude Code sees that merging the base branch or someone else's pushes would alter one of them, Claude doesn't perform that merge. Otherwise, Claude can bring in the base branch, self-running scripts included, and its instructions are to merge what others push to your branch. That code can then execute on your machine with your credentials. All of this applies during a watch, the continuing pull request work that `/ship` and `/steward` start.